**Can someone give me a curl one-liner to regenerate the signing secret on a Claude API organization webhook endpoint? What JSON do I send?**

You send no JSON. It is a `POST` with an empty body, marked by `Content-Length: 0`:

```bash
curl https://api.anthropic.com/v1/organizations/webhooks/$WEBHOOK_ENDPOINT_ID/regenerate_signing_secret \
    -X POST \
    -H 'Content-Length: 0' \
    -H 'anthropic-version: 2026-10-21' \
    -H 'anthropic-beta: webhooks-2026-10-07' \
    -H "Authorization: Bearer $ANTHROPIC_API_KEY"
```

Set `WEBHOOK_ENDPOINT_ID` to the endpoint's ID and `ANTHROPIC_API_KEY` to your key. The `anthropic-beta` line is required because the feature is in beta, and dropping it produces a `404`. Running the command invalidates the old secret immediately, so copy `signing_secret` from the output, which is the only response that shows it.